**Troubleshooting: a computer use model is missing after a move to Microsoft Foundry hosted on Azure**

*Symptom.* An application uses the computer use tool (Claude's screenshot, mouse and keyboard control of a desktop) with Claude Opus 5.6 on the Claude API. The team plans a move to Microsoft Foundry hosted on Azure and finds no computer use listing for that model.

*Cause.* Microsoft Foundry comes in two hosting forms with different computer use coverage. Foundry hosted on Anthropic shares its Messages API list with the Claude API and with Claude Models on Google Cloud, whether Anthropic managed or Google managed. On those platforms the tool is available for 14 models:

- Claude Fable 5.2, Fable 5.1 and Fable 5
- Claude Mythos 5.2, Mythos 5.1 and Mythos 5
- Claude Opus 5.6, Opus 5.5, Opus 5 and Opus 4.8
- Claude Sonnet 5.6, Sonnet 5.5 and Sonnet 5
- Claude Haiku 5.5

Foundry hosted on Azure has a shorter list of seven: Claude Opus 5.5, Opus 5, Opus 4.8, Sonnet 5.6, Sonnet 5.5, Sonnet 5 and Haiku 5.5. It names no Fable or Mythos model and leaves out Opus 5.6.

*Fix.* Either switch to a model in the Azure-hosted list, such as Claude Opus 5.5, or keep Claude Opus 5.6 and use Foundry hosted on Anthropic.

*Related case.* The sole beta model for computer use on Azure-hosted Foundry is Claude Haiku 4.5. Requests to it must carry the `computer-use-2025-01-24` beta header, which accompanies the `computer_20250124` tool version.